**What's the smallest valid patch to a `multiagent_20261001` block?**

*I've been fetching the agent, editing the block and sending everything back. That feels excessive.*

It's more than Claude Managed Agents (beta) needs. When an agent already has a `multiagent` block of type `multiagent_20261001`, an `agents.update()` that sends the same type is merged into the stored block level by level, and any key you omit keeps its stored value. Every object you do send needs its `type`, the outer block included. This `multiagent` value changes only the `workflows` member:

```json
{
  "type": "multiagent_20261001",
  "workflows": {"type": "disabled"}
}
```

The merge has limits. A `predefined_agents` list replaces the stored list, a member sent with a different `type` is replaced whole, and a key sent as `null` returns to its default.